**What Claude can do while a job is unfinished**

A slow custom tool has been answered as still running, and Claude has nothing else to work on. Polling the job repeatedly is one way out, and ending the turn without anything to report is another. Async tools on the Claude API supply a third: Claude calls a tool whose job is waiting. Your tool loop must be ready to answer that call in any response, even with zero calls running, once `tools` includes it. It is the wait tool, named `wait`.